Preinstalled runtimes are part of every cloud sandbox in Claude Managed Agents (beta), meaning the sandboxes that `type: cloud` environments provide. Three kinds of software are included from the start: common language runtimes, databases and command-line tools. For anything additional, an environment's `packages` field installs packages into the sandbox before the agent uses it.